The buffered `agent.message` event is always the authoritative record of an agent's response text in Claude Managed Agents (beta). It is emitted once the model request that produced it completes. Event delta previews, which show the text incrementally during generation, are only a best-effort display aid alongside it. A client may ignore the previews entirely, and the stream it receives is still complete and correct.